A team on Claude Platform on AWS needs only one model list for classifier refusals, the declines issued by safety checks, because both APIs there share it. The nine entries are Claude Haiku 5.5, Claude Sonnet 5.5 and 5.6, Claude Opus 5, 5.5 and 5.6, and Claude Fable 5, 5.1 and 5.2. What differs is the status: the feature is Available in the Messages API and Beta in Managed Agents.